A developer at a legal-tech startup generates long contract drafts with Claude, and some responses stop before the draft is finished. Her workaround is to paste the partial text into a fresh prompt and ask for the rest. She wants a supported way to carry on the same turn, and her manager asks which terms would cover it.

Resumable Messages on the Claude API fits this need: an application resumes a turn by sending further requests, called resuming requests. The feature is in beta and uses this beta header value:

```
resumption-2026-10-08
```

For the manager's question, Resumable Messages is provided as a beta feature under the customer's agreement with Anthropic, such as the Commercial Terms of Service, together with the Beta Services section of the Service Specific Terms.